A university research lab takes on visiting students who belong to none of the teams set up for Claude Code. Fatima, the lab's systems administrator, wants to check whether last week's reorganization left a default configuration for people like them.

In Claude Code's group-based managed settings, that default is the catch-all profile, the profile applied to users in no listed group. The Claude Compliance API shows it in the activity `org_claude_code_managed_settings_assignments_updated`, which is recorded when the list assigning groups to profiles is replaced.

Fatima fetches that activity type from `GET /v1/compliance/activities` and reads `catch_all_profile_id` in last week's record. If a catch-all exists, the value is that profile's tagged ID, in the form `cmsp_...`. The field is optional (a string or null) and is unset when the list has no catch-all.